An MCP server's request for a file can be turned down by Claude because of how much data it holds. More than 32 form fields, a field name above 128 bytes, a field value above 8,192 bytes, or a combined size above 65,536 bytes exceeds the limits on the upload target's form, and the request is refused. Refusal is also possible when the state string passed between an upload's two calls reaches 32,000 ASCII characters; that string is `requestState`. Connector uploads rely on the experimental `io.modelcontextprotocol/files` extension.